When a property manager's lease-entry bot fails with a 400 on Claude Sonnet 5.5 through the Claude API, its developer tries going backward: he swaps `computer_20251124` for the still older `computer_20250124`, hoping one of them is accepted.

Neither definition of computer use, the feature that lets Claude operate a desktop, works in that setup. Claude Sonnet 5.5 accepts only the computer toolset on the Claude API and Google Cloud, and `computer_20251124` returns a 400 there. Amazon Bedrock still accepts `computer_20251124` for Claude Sonnet 5.5. No platform accepts `computer_20250124` for this model, Amazon Bedrock included.

Staying on the Claude API, he declares the toolset, which is generally available with no beta header:

```json
{"type": "computer_toolset_20260801"}
```

He also updates the loop so that every `tool_result` echoes `"toolset_name": "computer"`.